Mei runs a Model Context Protocol (MCP) server that exposes live warehouse stock as a resource. The numbers shift constantly, and she wants clients never to count on an old copy. Her first idea is to send `-1` as the cache lifetime, meaning "do not keep this."

The right value is zero. MCP proposal SEP-2549 (created 2026-04-09, Final) defines `ttlMs`, the number of milliseconds a result may be considered fresh, and requires it to be >= 0. With `ttlMs: 0` on her `resources/read` result, the response SHOULD be considered immediately stale, and the client MAY re-fetch every time it needs the result. Her `-1` would break the rule. Clients that receive a negative value SHOULD ignore it and treat it as 0, so it would gain her nothing over the valid value. As the proposal is a historical record, the current MCP specification has the authoritative wording.